**Q: New to the Claude Duet phone app. Where is everything?**

Start at the bottom of the screen. The phone app for Claude Duet (research preview), a standalone app for iOS and Android, has three tabs there for keeping track of your work:

- **Chat** holds your main thread with Claude Duet.
- **Tasks** shows what Claude Duet is working on and highlights what needs your input.
- **Make** is where finished work, such as a slide deck or a dashboard, appears.

Beyond the tabs, you can add channels, which keep separate topics apart from your main thread. Channels are optional, and you don't need one to get started.